To have Claude Code run a command on an event, the JSON nests from the inside out. The command sits in a `{"type": "command", "command": "..."}` object, which belongs to a `"hooks"` array beside a `"matcher"`:

```json
{
  "matcher": "idle_prompt",
  "hooks": [
    {
      "type": "command",
      "command": "osascript -e 'display notification \"Claude is waiting\" with title \"Claude Code\"'"
    }
  ]
}
```

Entries of this shape form an array under the event name (`"Notification"` in this case), and that key lives in a top-level `"hooks"` object. This layout comes from the example configuration in `hooks-patterns.md`, part of the claude-automation-recommender skill in the claude-code-setup plugin.